**Forum answer: "My Claude Managed Agents session has no cap. Can I attach one now?"**

> A research session has been open since this morning and I forgot the budget. I want to limit it to $12. Also, a different session went slightly over its limit. Is that a bug?

For the first question, the answer is no. In Claude Managed Agents (beta), a session that began without a budget cannot receive one afterward. The same holds for a session whose cap you removed: a new cap cannot be set on it. A cap that still exists can be changed. To get a capped session here, create a new one and set the budget at creation.

When you do, check the unit. The field `max_list_cost.amount` takes a whole number of US cents written as a string. For $12.00 USD you write `"1200"`; the value `"12"` would mean 12 cents, just as `"125"` means $1.25 USD. Java and PHP spell the field `maxListCost.amount`, and C# and Go spell it `MaxListCost.Amount`. Spend is counted at public list prices.

The overshoot that you saw is expected behavior. On reaching the cap, the session pauses along with every one of its threads, but requests already under way can complete and the tool calls they produce still run. Final spend can land above the number you set.

If you later put this work on a schedule, a deployment budget applies the cap to each session that the deployment starts. It is not one total shared by all the runs.

A budget governs money only. Whatever the agent's tools permit, it can do up to the moment it hits the cap.